Ama Stewart has been asked to draw up a shortlist for her engineering director: products that can sit between the company's AI assistants and its Model Context Protocol (MCP) servers and direct the traffic. Her notes so far are a pile of links from colleagues.

The MCP Extension Support Matrix gives her a starting list. Under its "Platforms and gateways" heading, which covers platforms that manage or route connections between MCP clients and servers, it names four entries: Archestra.AI (archestra.ai), agentgateway (agentgateway.dev), ToolHive (github.com/stacklok/toolhive) and Kody (kody.codes). Each has a row with columns for six official extensions: MCP Apps, Client Credentials, Enterprise Auth, Skills, Tasks and Events. The community maintains the matrix and invites pull requests for inaccuracies, so Ama treats these four as the listed entries rather than as a survey of the market.